**Q: I added people to a group in Microsoft Entra ten minutes ago and nothing has shown up in Claude Enterprise. Is SCIM broken?**

Probably not. Microsoft Entra SCIM changes sync to Claude Enterprise about every 40 minutes, so ten minutes is well inside the normal interval. You don't have to wait for the next cycle, though. Open Organization settings → Organization and access, find Directory sync (SCIM), and click "Sync" to trigger a sync on demand after group changes.

The on-demand sync may be slow, because the button can kick off a big sync. Once it finishes, check the same settings page to confirm that users landed on the correct seat type.